**Q: We're two hours from a design review and Option A is clearly ahead. The Claude for Manufacturing trade-study skill will let us skip the sensitivity check, right?**

No. The trade-study-report skill in the Claude for Manufacturing plugin, published in the GitHub repository anthropics/claude-plugins-official, tells Claude to run a sensitivity analysis on every trade study. A sensitivity analysis varies the weights given to each criterion to see whether the ranking of options survives. The skill's wording is "This runs every time. It is never optional," and it names both of your circumstances as non-exceptions: the step runs regardless of how confident the ranking looks and regardless of how much time is left before the review.